**The crew's report and the sandbox in pr-review-crew**

The crew's report in Anthropic's pr-review-crew quickstart supplies the approval count that the `review-crew / people` check uses for low- and medium-risk changes. That report is written by the same job that ran the pull request's code in the sandbox. Because the count depends on a job that executes the pull request's code, the quickstart's CI README gives a short instruction: "Keep the sandbox on."